A solo consultant has one afternoon to try the gateway in a client's Amazon account and would rather not type every step by hand. Two things help her. The written walkthrough for deploying Claude apps gateway on AWS lives at https://code.claude.com/docs/en/claude-apps-gateway-on-aws. Its scripted counterpart is `setup.sh`, found in the `examples/gateway/aws` directory of the anthropics/claude-code GitHub repository, which runs that walkthrough end to end using the `aws` CLI, Amazon's command-line tool. She can read the walkthrough to understand the steps, then use the script to carry them out. Because these files are offered as a working example and not as a supported production deployment, she should adjust `setup.sh` to fit the client's environment.